**Found `/etc/mcp-gateway/config.yaml` while poking around an MCP tunnel container on Claude Platform. Did I miss installing a gateway?**

You missed nothing. `mcp-gateway` is another name for the proxy, Anthropic's component that terminates inner TLS and routes requests to your MCP servers by hostname. MCP tunnels (research preview) use two names for it, depending on where you look:

| Name | Where it appears |
| --- | --- |
| `mcp-proxy` | Image name, Compose service name, Helm container name |
| `mcp-gateway` | Container-internal config path `/etc/mcp-gateway/config.yaml`, Helm values prefix `gateway.config.*` |

The file you found is therefore the proxy's configuration, and Helm values beginning with `gateway.config.` concern that same proxy. The tunnel stack still consists of two containers, the proxy and cloudflared.